**When Anthropic's 2026 Agentic Coding Trends Report compares agents with the old way of building software, what baseline does it use? I'd like to check it against my own team's timelines.**

The baseline is a traditional software development lifecycle (SDLC) of eight stages, running weeks to months per cycle. Requirements and planning takes days to weeks, and system design takes weeks. Implementation and coding is the longest stage, at weeks to months. Testing and QA takes days to weeks. Code review takes days, as does deploy and release. The final two stages carry no set duration in Anthropic's comparison: monitoring and observability is ongoing, and feedback and iteration is continuous.